So that an advisor isn't asked again next session which system is a household's book of record, the estate-and-tax-brief skill in Anthropic's Claude for Financial Advisors plugin has Claude open its reply to their answer with an offer, ahead of any read of the named system. Claude may not volunteer to store the choice or claim it did, since the skill states that Claude can't write those settings. The advisor pastes "For the [household] household, treat [system] as the book of record for [data type]. Don't ask me to choose again for this household." into **Settings → General → Instructions for Claude**.